**`forceLoginGatewayUrl`: type, default and invalid values**

The Claude Code setting `forceLoginGatewayUrl`, which names the cloud gateway that the `/login` screen connects to, is a string. It must contain a full URL with the scheme included, and it has no value by default. In `managed-settings.json` it looks like this:

```json
{
  "forceLoginGatewayUrl": "https://claude-gateway.example.com"
}
```

A value that isn't a valid URL is reported on the sign-in screen. The remaining keys in the managed settings file continue to apply.